**Three places where Claude Enterprise membership is controlled**

Authority over a Claude Enterprise member is divided among the Admin API, claude.ai organization settings, and the organization's identity provider. Knowing which of the three owns a change explains many of the 400 responses that automation meets.

*The Admin API.* For roles, the API handles the two non-administrative values. `POST /v1/organizations/users/{user_id}` sets `user`, the standard member, or `managed`, a member whose permissions come from the custom roles on their groups. The key needs `write:members`, and setting `managed` adds a requirement for `write:rbac_groups`. The Python SDK form is:

```python
user = client.organization.users.update("user_01AbCdEfGhIjKlMnOpQrSt", role="managed")
```

*Organization settings in claude.ai.* The administrative roles `owner`, `membership_admin` and `primary_owner` are managed here. The role-update endpoint responds with 400 both to an attempt to grant one of them and to an attempt to alter a member who already holds one. The Members page in these settings also offers owners a **Sign out everywhere** action that needs no API key. It matches the API's beta sign-out endpoint in ending sessions, trusted devices and OAuth tokens and in removing push-notification registrations. The exception is the owner's own account, whose sessions the owner signs out from their claude.ai account settings.

*The identity provider.* An organization that uses advanced SSO or advanced SCIM provisioning has handed role management to its identity provider, and API role updates then return 400. When the provider manages membership, it is the only place where a member can be removed. The provider matters in other setups as well: a person who is removed while their provider account stays active can be added back by automatic provisioning the next time they sign in.